**Q: If I ask Claude for a proposal through the Bonsai plugin, Claude writes it and sends it to my client for me, correct?**

Only the first half is correct. With the Bonsai plugin, Claude drafts proposals, contracts and quotes from your templates, with pricing and taxes included. Sending is your step: Bonsai's Claude marketplace listing states, "You review and send from Bonsai." A request such as "Draft a web design proposal for Acme" therefore produces a draft, which you then check and send to the client from Bonsai. Bonsai describes the outcome as "A client-ready document in minutes."